**Around the Clock: When the Anthropic BDR Team's Claude Skills Run**

Business development reps (BDRs) work at the start of the sales process, where they qualify inbound demand and build outbound pipeline. In an article dated August 7, 2026, Anthropic BDR John Albert said both activities now run through Claude first at Anthropic. His skills operate on different rhythms.

**Overnight.** A skill running as a scheduled task prospects across Albert's entire book of accounts. It observes the current state of each one, for example who the team is in touch with, how the account uses Claude today, and what signals are relevant. Albert credits it with letting him cover the upwards of a hundred accounts he works at any given time.

**Morning.** Albert opens Claude and finds three things waiting for each account: a brief, a score, and an outbound play.

**Every hour.** The inbox skill scans a rep's inbox, picks out every thread that needs the rep's answer, and leaves a drafted reply to be read, edited, and sent by the rep. Of the workflows built on the team's sales knowledge base, a document of common questions and best answers, Albert says this is the heaviest.

**On a schedule throughout the day.** A lighter skill uses the team's CRM connector to scan for all new leads and draft a personalized first touch, so that leads are not left waiting.

**When a prospect disappears.** A second light skill, which Albert built, watches Gmail and Google Calendar. It notifies him of meeting no-shows and of prospects going dark so that he can follow up quickly.